An `owner` of `{"type": "organization"}`, a `source` of `"directory"` and a `sync_status` of `"success"` describe one sample plugin marketplace. The same record sets `default_installation_preference` to `"auto_install"` and `type` to `"plugin_marketplace"`. Its `name` is `engineering-tools`, and it is the documented example response of Get Plugin Marketplace (`GET /v1/organizations/plugin_marketplaces/{marketplace_id}`), which belongs to the Claude API's beta Plugins API and is restricted to Claude Enterprise organizations.